**Briefing: decisions that canva-creator leaves to the business owner**

Canva-creator is a skill in Anthropic's small-business plugin, published in the anthropics/knowledge-work-plugins repository on GitHub. It carries a marketing campaign from an approved brief to staged posts, and several of its rules hand a decision back to the owner rather than making it automatically.

Going live is the owner's call. Every social post enters HubSpot with the status `SCHEDULED` and never `PUBLISHED`, and each one can be edited or cancelled there.

Template choice also belongs to the owner on Canva Pro and Teams accounts, where the skill always confirms a template and never picks one on its own. Before generating, it completes an inventory of every slot in the template, since an empty slot in a multi-slot template renders as a placeholder landscape.

Quota trouble is escalated. The skill protects the Canva quota by handling calendar rows sequentially, 30 seconds apart, while a single row's candidate designs run in parallel. A second quota error stops generation so the owner can decide what happens next; the skill does not keep retrying. A single failed candidate is retried individually, and the full row is never regenerated because of it.

Follow-up work is offered, with limits. The lead suggestion is usually `growth-pulse`, triggered by "is my marketing working?", once posts start going out. Up to two more can follow: `social-content-engine` ("make the content") for the standing calendar and `ad-manager` ("my ads"). No more than three are offered, and an option the owner declined in the session does not come back.